**Removing the padding from a short prompt**

Buried in a comment-moderation service is an odd hack: pages of extra examples appended to a 600-token rule set. The author added them so that the repeated instructions would be long enough for the API to reuse on Claude Haiku 4.5.

The feature involved is prompt caching, and it has a minimum prompt length. On Claude Haiku 4.5 the minimum cacheable prompt is 4,096 tokens. On Claude Sonnet 5, Claude Sonnet 4.6, Claude Sonnet 4.5 and Claude Sonnet 4 it is 1,024. Claude Sonnet 5.6 lowers it to 512 tokens.

After migrating to Claude Sonnet 5.6, the service can delete the padding and cache the rule set as written, since it clears 512 tokens. Other short prompts that were too small to cache before are worth rechecking, while anything under 512 tokens still falls below the minimum.